**Which thread received a confirmation or tool result in an Amazon Bedrock session**

A tool confirmation or custom tool result in a Managed Agents session on Amazon Bedrock (beta) is routed either to the primary thread or to a subagent thread. The listed event shows which. If a subagent thread received it, the server fills in that thread's `sthr_`-prefixed ID. If the primary thread received it, no such value appears. The field to check on `user.custom_tool_result` and `user.tool_confirmation` events is `session_thread_id`.